**Collecting input before an MCP server starts a task**

Suppose a tool has to elicit information over `InputRequiredResult` before it can create an asynchronous task. The recommended order is to finish all of those exchanges synchronously, and only afterward return the task handle, `CreateTaskResult`. Such exchanges are known as multi round-trip requests (MRTR). The Model Context Protocol (MCP) Tasks Extension proposal SEP-2663 (created 2026-04-27) states this order as a SHOULD for servers that combine MRTR with task creation. Being Final, the SEP preserves the accepted design and does not reflect subsequent protocol changes.